A Claude Haiku 5.5 response with no visible reasoning can still come from a request in which the model thought, because thinking is on by default and its text is omitted by default. A developer who wants to read what happened asks for summaries with `display: "summarized"`. One who wants no thinking at all keeps the `effort` level at `high` or lower, since levels above that do not allow it, and sends `thinking: {type: "disabled"}`.